After a game studio removed the static keys from its dialogue-generation pipeline, the lead proposed closing the security ticket. The pipeline's Claude API tokens now expire quickly, so he figured little was left to protect.

Workload Identity Federation, which swaps a JWT signed by the studio's identity provider for a short-lived Anthropic token, does reduce the damage a leaked token can do. It is not a full security solution alone, though. Anthropic's trust rests on that signed JWT, so federated authentication can be no stronger than the upstream provider doing the signing.

The ticket should therefore stay open for work on the provider side. For defense in depth, the studio pairs federation with the controls its identity provider already supports: workload identity binding, conditional access and audit logging.